**Is there a web page where I can see the trace of a Claude Managed Agents session? I'd love to print a link in my Ruby logs.**

Yes, and you can build the link from the session ID. The URL pattern is `https://platform.claude.com/workspaces/default/agents/sessions/<session_id>`. After creating a session with `client.beta.sessions.create` in the Ruby SDK, print it like this:

```ruby
puts "Trace: https://platform.claude.com/workspaces/default/agents/sessions/#{session.id}"
```

Watch the `default` segment of the path. It is correct when your API key belongs to the Default workspace. If the key is in any other workspace, put that workspace's ID in place of `default`.